A 412 Precondition Failed response from the Claude API's beta Record Heartbeat endpoint means that the work item's actual `last_heartbeat` differs from what the caller said it expected. This check gives optimistic concurrency to heartbeats on work items in self-hosted sandbox environments, since the update depends on the two values matching. For work items in the `stopping` or `stopped` state, the server skips the comparison. Callers supply the expected value as a string in the optional query parameter `expected_last_heartbeat`.